When the Secret keeps its name and only its contents change, the pods of a Helm-installed Claude Enterprise MCP tunnel need a restart, since the tunnel client reads the connect token at startup. This is the case for installs where a secrets tool writes the token. First verify that the new token is in the Secret. Then trigger the restart by giving `tunnel.tokenVersion` a different value and applying it. The switch is done when the old pods are gone and all new ones are Ready, meaning connected to Anthropic.